**Does `experimental.evals` need the `./` prefix?**

*I know Claude Code plugin manifests insist on `./` for paths, so I figured `"quality/evals"` is invalid for my evals folder. Right?*

No, it's valid. The `./` requirement covers component paths, and `experimental.evals` isn't one, so the component path rules leave it alone. The key names a directory below the plugin root, and both `"quality/evals"` and `"./quality/evals"` are accepted.

```json
{ "experimental": { "evals": "quality/evals" } }
```

Two details are worth knowing. The value is checked by `claude plugin eval` at the time that command runs. And if you supply an array in `plugin.json`, only its first entry is used, so listing several directories won't add the later ones.